**Longtime Rubyist here, first time with Claude. What does a minimal request look like?**

With the Anthropic Ruby SDK, you create `Anthropic::Client.new` and call `client.messages.create` with three keyword arguments: `model`, `max_tokens` and `messages`. This Messages API request goes to `claude-opus-5-6`:

```ruby
require "anthropic"

client = Anthropic::Client.new

message = client.messages.create(
  model: Anthropic::Model::CLAUDE_OPUS_5_6,
  max_tokens: 1000,
  messages: [
    {
      role: "user",
      content: "What should I search for to find the latest developments in renewable energy?"
    }
  ]
)
```

Ruby keeps the snake_case `max_tokens`, in contrast to the PHP SDK's `maxTokens`. The `messages` value is an array of hashes, each carrying a `role` and its `content`, and the model constant is reached through `Anthropic::Model`.